Claude Opus 4.8 (`claude-opus-4-8`) and Claude Opus 4.7 (`claude-opus-4-7`) have identical advisor lists in the beta advisor tool. When either is the executor, the model that does the task and consults an advisor for guidance, 13 advisors are valid: Claude Mythos and Fable 5.2, 5.1 and 5, Claude Opus 5.6, 5.5, 5, 4.8 and 4.7, and Claude Sonnet 5.6 and 5.5. Claude Sonnet 5, Haiku 5.5 and Opus 4.6 are excluded.